**`was found without a corresponding ... block` after a `tool_use` stop**

This Claude API error signals that a follow-up request keeps a waiting server tool from running. If the message doesn't say that the tool is missing from the request, and the previous `stop_reason` was `tool_use`, the cause is content placed after the `tool_result` blocks in your user message. Send only the `tool_result` blocks, one for each client `tool_use` block.